Grounding decisions in an organization's approved data is the stated aim of pairing Claude with Qlik Cloud. As the Claude Marketplace listing for Qlik describes it, two parts are brought together to reach that aim: Qlik's analytics engine on one side and Claude's reasoning on the other. The listing calls this combination Qlik MCP.